**One minimum version and two latest versions in Java tracing**

Getting console spans for Claude requests in a Java application without the OpenTelemetry SDK involves two version rules. The OpenTelemetry artifacts, `io.opentelemetry:opentelemetry-sdk` and `io.opentelemetry:opentelemetry-exporter-logging`, are taken at whatever Maven Central lists as latest. The Anthropic Java SDK has a floor: if the build file declares it already, raise it to at least 3.27.0. In Maven:

```xml
<dependency>
    <groupId>com.anthropic</groupId>
    <artifactId>anthropic-java</artifactId>
    <version>3.27.0</version>
</dependency>
```